A `file_id` is how later Claude requests refer to a file that was uploaded a single time, so the file need not be uploaded again for each request. Files also travel the other way: when a skill or the code execution tool creates one, your application can download it. Both directions belong to the Files API on Claude Platform.